Claude Cowork, the knowledge work agent from Anthropic, carries multi-step tasks through to real deliverables. Anthropic's June 5, 2026 description adds that the work comes with citations back to the actual files and messages. The agent runs in the Claude desktop app, where it has access to local files and to connected apps like Slack and Google Drive.